Subtitle editors at a video studio want an agent that can fix a single caption line in their database. The developer names the operation `edit`, the obvious word, and the request comes back with a 400 error.

Claude Managed Agents (beta, header `managed-agents-2026-04-01`) restricts the names of new custom tools, the user-defined operations that your own code runs. A new name is rejected with a 400 error in three cases: it begins with `mcp__`, it begins with `ant__`, or it equals the name of a built-in agent tool. The built-in names are `bash`, `read`, `write`, `edit`, `glob`, `grep`, `web_fetch` and `web_search`.

Here `edit` collides with the built-in string replacement tool. Switching to `mcp__edit` or `ant__edit` would fail for a different reason. A name such as `subtitle_edit` breaks none of the three rules.